**The binary exists, but the agent will not start**

Noor deployed her Claude Agent SDK for TypeScript service to a new Linux host, and it failed while starting Claude Code. She listed the directory, and the native binary was there. The error on her old SDK version gave her little to work with.

Version 0.3.178 improved this message. From that release, spawn failures on an existing native binary explained the likely libc mismatch and suggested `options.pathToClaudeCodeExecutable`. The mismatch it names is a musl binary on a glibc host; musl and glibc are two different C libraries.

With 0.3.178 or later, Noor reads the explanation in the error and follows its suggestion: she sets `options.pathToClaudeCodeExecutable` to the path of a Claude Code executable that suits her glibc host. The message calls the mismatch likely rather than certain, so she confirms which library the host uses first.